**Decision guide: which Compliance API activity type answers the question?**

The `activity_types[]` query parameter of `GET /v1/compliance/activities`, the activity feed of the Claude Compliance API, narrows the results by type. It cannot be used in the same request as `exclude_activity_types[]`. Choosing well depends on telling apart types with similar verbs.

**Something was removed or ended**

| Question | Activity type | Fields to read |
|---|---|---|
| Was a scoped API key deleted? | `scoped_api_key_deleted` | `api_key_id` (tagged ID), `api_key_name`, optional `scopes` |
| Was an org service deleted? | `service_deleted` | `service_name` |
| Did a user revoke a specific session? | `session_revoked` | `actor` |
| Were scheduled seat tier downgrades called off? | `seat_tier_changes_cancelled` | `actor` |

The name of the last type mentions changes in general, but what it records is the cancellation of seat tier downgrades that had been scheduled. For a deleted scoped key, `scopes` lists what the key had, and it may be missing.

**Something was added or used**

To see seat tiers being bought or upgraded on a subscription, filter on `seat_tiers_purchased`. One type covers both purchases and upgrades. Its `item_allocations` map, which is optional and nullable, gives the desired seat tier allocations as item type to quantity.

To see an org service being set up, filter on `service_created`. The condition is that the service was created explicitly, and the record gives the org service name in `service_name`, for example 'external:my-service'.

To see whether someone used a second factor magic link with single sign-on (SSO), filter on `sso_second_factor_magic_link`.